A new hire takes over a garden-planning app whose Claude API planting advice is slow. He wants a diagnosis, and he is nervous about a tool rewriting code he hasn't read yet.

Typing the command with nothing after it leaves his files unedited:

```
/claude-api latency-optimize
```

It reads the code that calls the Claude API and any timing logs, works out where the time goes, and describes two or three changes that fit, each with its risks and what measuring it would take. It closes by stating the expected cost of timing them and asking for approval.

Adding a request changes that:

```
/claude-api latency-optimize make it faster
```

Now it makes the changes, uncommitted and separately revertible. A change that costs money is the exception: it is proposed with its price until he chooses a cost limit that covers it.